**How do I actually run one of the Anthropic Terraform provider examples?**

Set up a credential first. Then change into the example's directory, export your organization ID, initialize Terraform and apply. For the Claude Managed Agents `quickstart` in the `anthropics/terraform-provider-anthropic` repository, the commands are:

```bash
cd examples/managed-agents/quickstart
export TF_VAR_organization_id="<organization ID>" # `ant auth status` shows it
terraform init
terraform apply
```

Replace `<organization ID>` with your own value. One example departs from this pattern: `bedrock` takes `aws_account_id`, `aws_region`, and `agent_role_arn` instead of `organization_id`. Be aware that state and saved plans contain your configuration in plain text.